**When a web or mobile session uses local files and network**

Not every Claude Code session seen in a browser or on a phone is a cloud session. If the web or mobile interface is linked to a session running on your own computer, Claude relies on that computer's files and network connection, and no cloud environment is involved. The feature that makes this link is called Remote Control.